Connectors supply the context for the Claude Cowork message sweep, which groups a user's unread messages by topic and drafts replies. Through them, Claude reads Slack, Microsoft Teams and Gmail live. As a result, the sweep shows what is actually sitting unread at the moment it runs, rather than the contents of a stale export.